`allowed_domains` and `allowed_hosts` are separate lists that live in different parts of Claude Managed Agents. The first is a setting on the web tools, `web_search` and `web_fetch`, of `agent_toolset_20260401`. The second belongs to the environment. When a web tool is enabled and the sites are known in advance, they go in `allowed_domains`. If the environment also uses `limited` networking, the same sites must be entered in `allowed_hosts` as well.